**Decision guide: handling noisy jobs in Claude Code**

Command output in Claude Code is appended to the conversation and re-sent on later turns. Lydia Hallie's article "Maximizing the value of your Claude Code sessions" (August 14, 2026) describes several ways to keep it down, and the choice depends on the job.

**Is it a command you run all day?** Write it into CLAUDE.md with its quiet flags, the way you would type it. Two or three commands are enough. Her sample instruction is:

```
run a single test file with npx vitest run <file> --reporter=dot
```

**Do you want a fixed rule instead of Claude's judgment?** Hallie notes that Claude will often quiet output itself using flags and `tail`. For those who prefer not to rely on that, the docs include a small hook that rewrites noisy commands before they run so only the lines that matter come back.

**Does the job produce lots of output you don't need to keep?** Use a subagent, which works in a separate context window with its own system prompt, the tools and your CLAUDE.md, but without your conversation. You can ask directly: "go through this log in a subagent". The main session receives only what the subagent chose to report, and the rest is thrown away.

**Is the job small?** Keep it in the main session. A subagent sometimes re-reads material the main session already had and pays for its own turns, so for small work it is just overhead.

**Do you delegate the same noisy job repeatedly?** Give it a subagent definition of its own containing `model: haiku` (or `sonnet`). Without that, it runs on whatever model the main session is using.